**Worked example: listing project tag keys with the Python SDK**

An engineer at a Claude Enterprise organization wants to tag claude.ai projects with cost codes through the Admin API, using project tags (beta). The first step is to see which tag keys, the reporting categories, exist. With an Enterprise Admin API key in the `ANTHROPIC_API_KEY` environment variable, the code is short:

```python
client = anthropic.Anthropic()

for tag_key in client.beta.organization.apps.project_tag_keys.list():
    print(f"{tag_key.key}: {tag_key.id}")
```

The List Project Tag Keys response looks like this:

```json
{
  "data": [
    {
      "type": "project_tag_key",
      "id": "tkey_011CBw5RtN2mKq8sHbYx3LdZ",
      "key": "team",
      "allow_any_value": true,
      "created_at": "2026-11-12T16:40:09Z",
      "archived_at": null
    },
    {
      "type": "project_tag_key",
      "id": "tkey_011CApj74oBi3YEPAowfXi4W",
      "key": "cost_code",
      "allow_any_value": false,
      "created_at": "2026-11-06T18:02:00Z",
      "archived_at": null
    }
  ],
  "next_page": null
}
```

Only active tag keys come back, and the newest is first, which is why `team` precedes `cost_code`. A response contains at most 20 keys unless more are requested.

The engineer notes three fields. The `key`, here `cost_code`, is the name to send when setting or removing a project's tags. The `id`, here `tkey_011CApj74oBi3YEPAowfXi4W`, is what to send when adding a value to that key's list. And `allow_any_value` says which values are permitted. Because `cost_code` has `false`, a project can take only values on its list, shown as **Predefined values only** in claude.ai. Because `team` has `true`, shown as **Any value**, a project can take any valid value other than an archived one.